After a failed attempt to create a workspace with your own Amazon S3 bucket attached for Enterprise Frontier Safeguards (beta), the Claude Admin API error code tells you whether a workspace exists. None was created if the code is `grant_required`, `transcripts_storage_required`, `human_review_on_with_external_storage`, `baa_confirmation_required`, `approval_required`, or `authorization_check_unavailable`. For the last of these, the remedy is a timed retry: the `Retry-After` header gives a number of seconds to pause before you resend the Create Workspace request.